Showing IT how work really runs is the benefit of having a process's owners build the first version of a tool, according to Greg Schloemann, a VP in the AI Transformation Office at World Wide Technology (WWT). The question then becomes how to harden that prototype into something every employee can use. Anthropic's case study describes this division of labor at WWT: prototypes come from business teams working in Claude, and the proven ones go to IT to become enterprise applications.